**How to work through pending requests for a higher spend limit**

When a Claude Enterprise member clicks **Request more usage** in claude.ai, a spend limit increase request is created. The Spend Limits API lets an admin process these requests with an Enterprise Admin API key. The API serves Claude Enterprise organizations only. The steps below use the Python SDK.

**1. List what is waiting.** `GET /v1/organizations/spend_limit_increase_requests` returns requests with the most recent first and needs the `read:spend_limits` scope. It filters on `status[]` (`pending`, `approved`, `denied`) and on `actor_ids[]`.

```python
client = anthropic.Anthropic()

increase_requests = client.beta.organization.spend_limits.increase_requests.list(
    status=["pending"], limit=50
)

for increase_request in increase_requests:
    print(f"{increase_request.id}: {increase_request.status}")
```

**2. Read the context.** A pending request normally includes a live `spend_summary` holding the requester's current effective spend limit and period-to-date spend. That is enough to decide without another lookup. Handle the case where it is `null`, which happens when it could not be computed.

**3. Choose the new limit yourself.** The request contains no requested amount, so the admin supplies one.

**4. Approve.** `POST /v1/organizations/spend_limit_increase_requests/{id}/approve` requires `write:spend_limits`. It writes a per-user spend limit at your `amount` and moves the request to `approved`.

```python
increase_request = client.beta.organization.spend_limits.increase_requests.approve(
    "slir_01AbCdEfGhIjKlMnOpQrSt", amount="75000", suppress_notification=True
)
```

The amount is in minor units of the billing currency, so `"75000"` is $750.00 in USD. Anthropic emails the member about the approval by default, and `suppress_notification=True` turns that email off.